**Could someone show a complete Java call that creates a cloud environment for Claude Managed Agents? I keep getting lost in the nested builders.**

Three builders are nested in the Anthropic Java SDK call. `EnvironmentCreateParams` takes the name and the config, `BetaCloudConfigParams` is that config, and `BetaLimitedNetworkParams` supplies its networking. The create method is in the beta namespace:

```java
import com.anthropic.client.okhttp.AnthropicOkHttpClient;
import com.anthropic.models.beta.environments.BetaCloudConfigParams;
import com.anthropic.models.beta.environments.BetaLimitedNetworkParams;
import com.anthropic.models.beta.environments.EnvironmentCreateParams;

var client = AnthropicOkHttpClient.fromEnv();

var environment = client.beta().environments().create(EnvironmentCreateParams.builder()
    .name("my-dev-env")
    .config(BetaCloudConfigParams.builder()
        .networking(BetaLimitedNetworkParams.builder()
            .allowPackageManagers(true)
            .allowMcpServers(true)
            .build())
        .build())
    .build());
```

Each builder ends with its own `.build()`, working from the innermost outward. This example creates an environment named `my-dev-env` with limited networking that allows package managers and MCP servers.